**Q: A coworker with no Claude account has been DMing Claude Tag, and now it's asking her to connect one. Who was paying before, and what changes?**

Your organization was paying. Under the default `Who can tag Claude` option, `Anyone in your connected Slack workspaces`, someone who hasn't connected a Claude account can DM Claude Tag (Claude working in your Slack) one-to-one for a limited time on the organization's bill. Slack guests are excluded from this. After that period, Claude Tag asks the person to connect an account, and their one-to-one DMs then run on that account. Group DMs work differently: she can ask there without connecting an account, and the per-person limits don't apply.